**Q: The VPC endpoint form asks for a service name. I pasted the API hostname for Claude Platform on AWS. Is that the right value?**

No, those are two different strings. AWS PrivateLink connects your VPC to Claude Platform on AWS through an interface VPC endpoint, and that endpoint takes a service name in this format:

```text
com.amazonaws.{region}.aws-external-anthropic
```

For a workspace in `us-east-2`, you would enter:

```text
com.amazonaws.us-east-2.aws-external-anthropic
```

What you pasted, `aws-external-anthropic.{region}.api.aws`, is the hostname in the base URL that API requests are sent to. Also check where you're creating the endpoint: it belongs in the AWS region of your workspace.